After years of losses, a solar installer projects its first profit, and its finance manager asks how much of the old losses can reduce this year's tax. The formula reference in the 3-statement-model skill of the model-builder plugin, in Anthropic's anthropics/financial-services repository, caps the use of a net operating loss (NOL) against pre-tax income (EBT):

```
  If EBT > 0:
    NOL Available = Beginning NOL Balance
    Utilization Limit = EBT × 80%  (post-2017 federal limit)
    NOL Utilized = MIN(NOL Available, Utilization Limit)
    Taxable Income = EBT - NOL Utilized
  If EBT ≤ 0:
    NOL Utilized = 0
    Taxable Income = 0
    NOL Generated = ABS(EBT)

Taxes Payable = MAX(0, Taxable Income × Tax Rate)
```

The 80% figure is the post-2017 federal limit. With a beginning NOL of 500 and EBT of 200, the limit is 160, so 160 is utilized and taxable income is 40. When EBT is zero or negative, both NOL utilized and taxable income are 0. The MAX term is there because taxes cannot be negative; losses create an NOL asset instead.